**"Get embed code" for published chat artifacts**

"Get embed code" gives you code that you can paste into another website to embed a Claude chat artifact there. You click it after publishing, so it applies to legacy artifacts made public with "Publish" on Free, Pro, Max, and Ultra plans. The Allowed domains field controls where the artifact may be embedded. Enter the websites that are permitted to embed it, and separate them with commas.